**Our gcloud script already creates the KMS key and its IAM bindings. Can the Anthropic half of CMEK setup be automated too?**

On Claude Platform, yes. Setting up a customer-managed encryption key (CMEK) with Google Cloud KMS has two halves: creating, labeling and sharing the key in Google Cloud, then adding and attaching it in Claude. For the second half, the Admin API can take the place of the Claude Console screens, so a script can add the key and attach it to a workspace.

Review the attach step carefully before running it unattended. Attaching a key can't be undone: it can't be removed from the workspace or replaced, and Anthropic can't recover the protected data if the key is deleted.